A graduate student rewrote her analysis script to remove a loop inside a loop. On her tiny sample file, the running time barely moved, and she suspects the rewrite was wasted effort.

The result matches what Anthropic describes in "Optimize code performance quickly," an article dated October 6, 2025. Replacing O(n²) algorithms with O(n) implementations shows dramatic gains with large datasets but minimal difference with small ones. In this notation, O(n²) means work grows with the square of the input size, as nested loops can cause, and O(n) means it grows in proportion to the input. A small sample therefore hides the benefit. To judge the rewrite fairly, she should time both versions on a large dataset. The article notes that tools like Claude Code can generate benchmark tests to measure improvements objectively.